**Q: So I've been playing with the browser tools in the Claude Messages API, and I'm curious: how does a click say where on the page it should land? Is it always pixels?**

Not always. The Claude Messages API's browser toolset describes where to act with the type `BrowserClickTarget`, which takes one of two forms. A `BrowserCoordinateTarget` is a point in the browser viewport, given in pixels. A `BrowserRefTarget` is an element reference, obtained from a prior `read_page` or `find` result. The `type` field tells them apart:

```json
{ "type": "coordinate", "x": 120, "y": 340 }
```

```json
{ "type": "ref", "ref": "ref_7" }
```

The `double_click` tool, for example, accepts either form as its `target`.